**Q: I'm new to this. My agent hands work to subagents that run in parallel, and I can't see when they begin or finish. Can I get a callback for that?**

You can, in either language. The Claude Agent SDK offers two hook events for subagents, and both are available in Python and TypeScript. Hooks are callback functions that run your code when an agent event happens.

`SubagentStart` fires on subagent initialization, which makes it useful for tracking parallel tasks as they spawn. `SubagentStop` fires on subagent completion, where you might aggregate the results from parallel tasks.

To use them, add `SubagentStart` and `SubagentStop` as keys in the `hooks` field of your agent options, which is `ClaudeAgentOptions` in Python or the `options` object in TypeScript.